`plan` is the Claude Agent SDK permission mode in which Claude explores the codebase and produces a plan. It fits code review or the lead-up to a large change. During planning, `AskUserQuestion` calls and most edits made with Claude's file tools outside protected paths go to your `canUseTool` approval callback, even when an allow rule matches. A `PreToolUse` hook returning `allow` doesn't keep those edits from the callback either.

```python
from claude_agent_sdk import ClaudeAgentOptions

options = ClaudeAgentOptions(permission_mode="plan")
```